A compliance certification that later proves wrong can be used against the company, and a policy gap closed too early leaves exposure unaddressed. Those two risks are why certifying compliance and closing a gap as resolved are treated as actions with legal consequences. The explanation appears in the message shown to non-lawyer users by the gap-surfacer skill, which belongs to the regulatory-legal plugin in Anthropic's claude-for-legal repository on GitHub.